The Zoom Virtual Agent API is counted in the Zoom plugin's Virtual Agent reference as having 12 endpoint operations spread over 9 path templates. A path template is a URL pattern, such as `/km/kbs/{kbId}/articles`, that more than one HTTP method can share. The reference groups the operations under 2 tags: Knowledge Management holds 7 operations and Report holds 5. The Zoom plugin is a partner-built Claude plugin in anthropics/knowledge-work-plugins.